Create Plugin Version, the Claude Plugins API call at `POST /v1/organizations/plugins/{plugin_id}/versions`, has a rate limit of 60 requests per minute per organization. The allowance is not reserved for this endpoint: every Plugins API request that creates, changes or deletes something draws on the same 60. The API is for Claude Enterprise organizations only, not for Claude Console organizations or organizations with HIPAA readiness enabled.